Marcus runs operations for a property-management firm. A colleague's Claude-based prototype works on a laptop, and the plan so far is to switch it on for everyone on Monday. Marcus wants a checklist first.

One reference answer in the evaluation set of the Claude Cookbook guide "Retrieval augmented generation" (published July 2, 2024) listed seven rollout practices that he can work through:

1. Implement retry logic for error handling.
2. Carry out thorough staging and testing.
3. Run load testing.
4. Set up error handling and logging.
5. Roll out gradually.
6. Provide documentation and training.
7. Put monitoring and alerting in place.

Against this list, the Monday plan skips the gradual rollout. Marcus replaces it with a staged release to one office, assigns an owner to each of the other six items, and schedules training for the staff.